**Our usage tier on the Claude API has a name I don't recognize. Did we get downgraded, and do Sonnet and Haiku limits still differ from Opus?**

You weren't given lower limits. On June 26, 2026, Anthropic raised rate limits across the Claude API and consolidated usage tiers into three, named Start, Build, and Scale. Most organizations moved to a higher tier, none ended up with lower limits than before, and nobody had to take action. As part of that change, Claude Sonnet and Claude Haiku rate limits were brought level with Claude Opus at every tier. Your tier and current limits appear in the Claude Console at platform.claude.com/settings/limits.